Up to 90% of the work time on business proposals and bid responses was cut by an AI system built to help write them, according to an Anthropic customer case study. The figure is an upper bound, and it appears among the writing and analysis results of a company-wide Claude adoption. The team that built the system works at Quantium, the analytics and AI consultancy.